**Every sample I've seen of calling an undocumented endpoint from Go uses a map and an `*http.Response`. Could I use my own structs instead?**

Yes, provided `encoding/json` can handle them. The map and the raw response are only one valid pairing for `client.Post` in the Anthropic Go SDK:

```go
var (
	params map[string]any
	result *http.Response
)
err := client.Post(context.Background(), "/unspecified", params, &result)
```

For `params`, four kinds of value are accepted: an `io.Reader`, a `[]byte`, any object that `encoding/json` can serialize, or one of the library's own "...Params" structs. For `result`, there are also four: a `[]byte`, an `*http.Response`, any object that `encoding/json` can deserialize, or a model defined by the library. Your structs fall under the `encoding/json` case on both sides. As in the sample, `result` is passed by address.